**One tool search returned 12 tools. I thought that was impossible?**

*Claude API, regex search. Earlier searches never gave more than five matches, so I hard-coded that in a test.*

Five is the default, and your test treated it as a fixed cap. The tool search tool returns up to 5 matching tools per search unless the search input says otherwise. On any model, Claude can include a `limit` field in that input and set it to any integer from 1 to 10,000. A search input that allows 12 matches looks like this:

```json
{"pattern": "weather", "limit": 12}
```

Look at the input of the `server_tool_use` block for that search to see the value that was set. Note that `limit` can go below the default too, down to 1.